Someone looking for Claude Science today will find it in Claude rather than in a separate desktop program. The standalone program that used to offer it, the Claude Science desktop app, has been shut down: Enterprise plans lost access on January 8, 2027, and Pro, Max, Ultra and Team plans lost it earlier, on December 16, 2026.